An insurance-claims triage tool runs agents on company hardware. Its Go monitoring service guesses at the backlog by counting log lines, and the team would like a real number, along with a quick terminal check during incidents.

Self-hosted Claude Managed Agents (beta) has an endpoint for this: `GET /v1/environments/{environment_id}/work/stats` returns the state of an environment's work queue, where items wait for workers to claim them. The method name depends on the language:

- Go and C#: `client.Beta.Environments.Work.Stats()`
- Python, TypeScript and Ruby: `client.beta.environments.work.stats()`
- CLI: `ant beta:environments:work stats`

The monitoring service calls the Go method in place of parsing logs, and whoever is on call runs the CLI command. Both should run outside the worker host, authenticated with the organization API key.